**Questions and answers on "Building signals that trade themselves"**

*What is this session?*
It is a Code with Claude London talk by Tushara Fernando about Man Group, a regulated investment firm, and its use of Claude Code. A recording is offered on the session's claude.com page.

*Which parts of the signal work did AI perform?*
The session description lists three. AI researched the trading signals, backtested them and proposed them. A trading signal is an indicator that guides buying or selling, and a backtest checks a signal against historical data.

*Were the signals actually in use?*
According to the description, they were. It opens by saying, "There are trading signals in production at Man Group right now — running real capital — that were researched, backtested, and proposed by AI." The words "right now" refer to the time when the description was written.

*How did Claude Code learn the firm's methods?*
Fernando points to a governed skills framework and a core data layer. Through them, Claude Code was taught how the firm's quants, its quantitative specialists, have worked for decades.

*What does the session offer people at other firms?*
Its description says that the audience leaves with a governance model. The stated purpose of that model is to let compliance approve the use of AI on a firm's "most load-bearing workflows," meaning the ones on which the most depends.